`permission_mode.accept_all_edits` is a slug for the Claude Office add-in's `disabled_features` key. When it is listed, users stay in the "Ask before edits" permission mode. Neither "Accept all edits" nor "Skip all permissions" can be turned on, and anyone already in one of those two modes is moved back. The slug does not touch "Always allow" choices that users make for connectors, which are MCP servers.

```bash
disabled_features='permission_mode.accept_all_edits'
```